# Worked example: following a connector request through the Activity Feed

Three members of a Claude Enterprise organization each ask for the same connector in claude.ai. This example traces what appears in the Admin API's Connectors API (in beta, unavailable with HIPAA readiness enabled) and in the Activity Feed, the Compliance API's event record.

**The requests arrive.** A member's request produces an `admin_request_created` activity whose actor is the member and whose `request_type` is `enable_connector`. The activity does not say which connector was wanted, so you look that up with a Compliance Access Key holding `read:compliance_org_data`, with the Compliance API on:

```bash
curl --fail-with-body -sS \
  "https://api.anthropic.com/v1/organizations/connector_requests" \
  -H "x-api-key: $ANTHROPIC_COMPLIANCE_ACCESS_KEY" \
  -H "anthropic-version: 2026-10-21" \
  -H "anthropic-beta: ce-connectors-2026-09-16"
```

The three requests show up as one entry, because the list has one entry per connector that current members asked for. Each entry gives a status (`pending`, `approved` or `denied`) and who decided. The individual asks are at `GET /v1/organizations/connector_requests/{directory_connector_id}/requesters`, one entry for each time a current member asked.

**Outcome A: an Enterprise Admin API key approves.** The feed records `admin_connector_request_resolved` with `decision` set to `approved`. With all three members still waiting and answered, `resolved_count` is `3`. When the approval adds the connector, `mcp_server_created` is recorded as well.

**Outcome B: an owner approves in claude.ai.** Owners approve by adding the connector. Normally the only resulting activity is `mcp_server_created`.

**Outcome C: a key or an owner denies.** The feed records `admin_connector_request_resolved` with `decision` set to `dismissed`. Note the vocabulary difference: the activity says `dismissed`, while the status value in the Connectors API is `denied`.